Input buffering is the default for tool calls in a Claude Messages API stream: the API holds each key and value of a `tool_use` block's `input` until it is complete. While the model generates a value, there might be a delay between streaming events. Once a key and its value are whole, the API emits them as multiple `content_block_delta` events containing chunked partial JSON. A tool that needs its parameter values streamed in a fine-grained way can enable that individually with `eager_input_streaming`.